A product lead at a language-tutoring startup wants learners and teachers to meet face to face inside the company's own app, with its own layout and controls. An ordinary Zoom meeting is not what she has in mind. She asks Claude, with the Zoom plugin installed, where to look for guidance.

The partner-built Zoom plugin in Anthropic's knowledge-work-plugins GitHub repository includes a skill for this case, named `build-zoom-video-sdk-app` and invoked as `/build-zoom-video-sdk-app`. It is a reference skill for the Zoom Video SDK, the kit for building custom video experiences on Zoom's infrastructure. Its description sets the condition for using it: after routing to a custom-session workflow, "when the user needs full control over the video experience rather than an actual Zoom meeting." Her tutoring app fits that condition, because she wants to control the whole experience.